After a podcast-hosting company renames its internal endpoints, a teammate says he updated the URL paths in Claude's Slack setup. The developer compares two log records to confirm it and sees no difference.

Comparing Claude Tag rule events in the Activity Feed, such as two `ccr_agent_proxy_rule_updated` events with the same `rule_id`, doesn't show an edit to the text of a path pattern or path prefix. The events never hold that text. Where the current text is found depends on what was edited:

- For a domain entry in a Bundle, read the domain entry.
- For a Bundle credential, read the credential.
- For a read-only credential, look in claude.ai, the only place where its paths appear.

A verification script using the Claude Tag API, in beta for Claude Enterprise organizations only, therefore can't check a read-only credential's paths, and a person has to look at them in claude.ai.